# Code review: a CI script for `ant apply`

A pull request adds CI for a repository that defines Claude Managed Agents resources as files and syncs them using `ant apply` from Anthropic's `ant` CLI (2.18.0 or later). The project keeps them in `agents/` and `environments/`. The proposed script runs on every branch:

```sh
cd ci
ant apply ..
```

**Comment 1: this never applies anything.** The job has no terminal, and in that case `ant apply` prints the plan and exits. Changes happen only with `--yes`, which stands for approval. The plan being approved also includes whatever `claude-lock.json` already tracks, beyond the paths passed.

**Comment 2: wrong working directory.** `claude-lock.json` maps files to resource IDs, and the first run writes it wherever the command runs. Run from the directory that holds it, normally the repo root. It has to be committed, because it is what lets the next run update existing resources rather than duplicate them.

**Comment 3: the target is too wide.** Pointing at the whole repository walks it at every depth. The walk picks up files with a top-level `type:`, files directly in `agents/`, `environments/`, `memory_stores/`, `vaults/` or `deployments/`, filenames that are or begin with `agent`, `environment`, `memory_store` or `deployment`, and directories containing `SKILL.md`. A conda `environment.yml`, a Kubernetes `deployments/` folder or a Claude Code plugin would match. Name the project's resource directories instead.

**Comment 4: separate preview from apply.** Pull requests should only preview. A push to the default branch applies, because there the merge is the approval.

Suggested replacement, run from the repo root:

```sh
# on pull requests
ant apply --dry-run agents environments

# only on push to the default branch
ant apply --yes agents environments
# then commit claude-lock.json
```